**Q: I figured Anthropic's async Python client runs on aiohttp out of the box, since it's async. True?**

No. `anthropic.AsyncAnthropic`, the async client in the Anthropic Python SDK, uses the httpx2 backend by default. The backend is the HTTP library that carries your requests to the Claude API. The aiohttp backend is an alternative intended for high-concurrency async workloads, and you have to opt in. It requires the `anthropic[aiohttp]` extra:

```bash
pip install "anthropic[aiohttp]"
```

Once the extra is installed, you select aiohttp by passing `DefaultAioHttpClient()` as the `http_client` argument of `AsyncAnthropic`. A client created as `anthropic.AsyncAnthropic()` with no arguments stays on httpx2.